**What green `+N` and yellow `~N` mean in a Claude Code status line**

A green `+3` means three staged files, and a yellow `~2` means two modified files. A status line script for Claude Code gets the first number by counting the output lines of `git diff --cached --numstat` and the second by counting those of `git diff --numstat`. The branch name beside them comes from `git branch --show-current`. Before any of this, `git rev-parse --git-dir` confirms that the directory is a repository. If it isn't, the line falls back to just the model name and directory. This is Claude Code's git status example, written in Bash, Python and Node.js.